**totalVI: noisy protein signal**

totalVI is an scvi-tools model that works with protein data such as CITE-seq counts. When its protein signal is noisy, the scvi-tools troubleshooting guide in Anthropic's Bio-Research plugin (anthropics/knowledge-work-plugins) recommends using denoised protein values, the second output of `get_normalized_expression`, and checking the isotype controls, which should have low expression.

```python
_, protein_denoised = model.get_normalized_expression(return_mean=True)

for i, name in enumerate(adata.uns["protein_names"]):
    if 'isotype' in name.lower():
        print(f"{name}: mean={adata.obsm['protein_expression'][:, i].mean():.1f}")
```